An agent framework that adds a reminder after every tool output can break Claude API turns that mix tool types. If Claude directly called a server tool such as `web_fetch` that has not run yet, and your user message places a text block behind the client `tool_result` blocks, the API treats the assistant turn as finished while the server call still lacks a result. The request is rejected with status 400 and the type `invalid_request_error`, with a message like this:

```text
`web_fetch` tool use with id `srvtoolu_01HxbWnMRmbWyMfUtJKC45rA` was found without a corresponding `web_fetch_tool_result` block
```